By the tenth exchange, a wedding seating planner's requests to Claude measure far larger than the visible chat suggests. The developer tallied only the couple's messages and Claude's written answers, although the app also sends back the reasoning from each reply.

That reasoning sits in `thinking` blocks within assistant turns. On Claude models that keep thinking from all prior turns, the blocks from previous assistant turns count toward input tokens, on top of the thinking in the current assistant turn. A tally of visible text misses them. Models that keep only the last turn behave differently: the API strips the earlier blocks, and they do not count.

The fix is to measure the full conversation with the token counting endpoint. In Python, the developer passes the production `model`, the `thinking` setting and the complete `messages` list, thinking blocks included, to `client.messages.count_tokens`, which returns an estimated `input_tokens` value.